**Claude Opus 5.6 request fails with this 400 on the Claude API. Is my payload malformed?**

```json
{
  "type": "error",
  "error": {
    "type": "invalid_request_error",
    "message": "In order to access this model, your organization or workspace must have data retention enabled."
  }
}
```

This error points at your data retention configuration. Claude Opus 5.6 is a Covered Model, meaning it requires 30-day retention unless your organization qualifies to use it with zero data retention. When the configuration doesn't meet that requirement, the API returns this 400 `invalid_request_error`. Claude Fable 5.2, 5.1 and 5 behave the same way, while Claude Mythos models return a 404 `not_found_error`. With a legacy zero data retention arrangement, you can enable 30-day retention for the workspace.